`ready_idle_sessions` is a metric of the Claude Code self-hosted runner, described in the changelog for version 2.1.337. It counts sessions that were re-opened with nothing to run. The same release changed how the runner treats these sessions: one is released at `--release-idle-session-min` if that is sooner. Claude Code is Anthropic's agentic coding tool.